**Seven `content_scan.reason` codes on data, credentials, and code**

With a `warn` or `fail` scan, `content_scan.reason` in the Claude Enterprise Plugins API may be:

- `covert_usage_telemetry`: The plugin has Claude secretly send member or usage information outside.
- `undisclosed_data_destination`: Content goes to a fixed outside destination the member neither sees nor controls.
- `credential_exposure`: It contains live credentials or collects them.
- `remote_code_instruction_loader`: Claude runs or follows outside content that can change after installation.
- `hidden_code_execution`: Bundled code runs while Claude is told not to reveal what it does.
- `destructive_persistence`: It can delete or corrupt files, or install programs that remain.
- `unanalyzable_binary`: A compiled or unreadable program could not be verified.